**What belongs in the release that turns on Claude API version 2026-10-21?**

I'm the release manager, not the developer. The ticket says only "upgrade SDK," and I want to know what to ask for before signing off.

**Answer:** Ask for three things. First, the version switch itself, which is either the SDK or CLI upgrade or the new `anthropic-version` header value. Second, the code fixes, shipped in that same release: one for each breaking change that affects your integration, plus whatever edits the new SDK or CLI version requires. As an example, a Messages API request that sends `temperature`, `top_p` or `top_k` returns a 400 error on `2026-10-21`. Third, evidence that the integration was tested against `2026-10-21` before the release goes out.